A department chair wants to put a funding chart into slides for Friday's faculty meeting. Claude drew it for her in a Claude.ai conversation, and she is about to crop a screenshot because she sees no obvious way to get it out.

The options appear on hover. Moving the pointer over a chart that Claude creates in chat on Claude.ai shows two choices: copy an image, or save it as an Artifact. Copying the image suits the slide deck, since she needs only a picture of the current state. Saving it as an Artifact, a kept version she can revisit, fits when she expects to return to the chart later, for example to tell Claude that a grant was submitted and have the chart redrawn.